A retired drama teacher named Anil is taking the Delulus Productions filmmaking course. This week he has a loose idea to develop, a cast of characters to define, and prompts to write for Midjourney. He wonders whether the Delulus Director plugin for Claude is meant for jobs as different as these.

The part that addresses his question is course-routing, one of two items included in the plugin. Its description in the Claude marketplace says to use it for Delulus Productions course work with the Delulus Director connector, the plugin's other item, which connects to director.delulus.productions. The work it names includes developing ideas, story and the Beat Map, the Script Draft, characters and Midjourney prompts, acting, and editing.

All three of Anil's tasks are on that list, and so are the acting and editing work he has planned for later.